**Sharing Claude Tag access across Slack channels**

Beatriz administers Claude in her company's Slack. She configured one channel's access and has been repeating the same setup by hand for others. Meanwhile, people in a second workspace report getting a notice where Claude used to answer.

The Claude Code 2.1.334 release (December 1, 2026) addressed the first problem in Claude Tag admin settings. It added "Copy settings to…" to the menu on Slack workspace and channel pages, which shares the access bundles attached there with other workspaces and channels. Beatriz opens the configured channel's page and chooses that menu item.

The release also explains the notice. It removed the earlier Claude in Slack app's remaining answers in workspaces not connected to Claude Tag, Pro and Max accounts included, and most people there now get a notice instead. She should check whether that workspace is connected to Claude Tag.